**Q: Does the legal-clinic setup just save the config and end, with nothing shown to me?**

It shows you things first. When Claude writes the clinic's context file, `~/.claude/plugins/config/claude-for-legal/legal-clinic/CLAUDE.md`, the cold-start-interview skill in Anthropic's claude-for-legal repository tells it to display two items for confirmation: the supervision choice and the practice-area templates. The supervision choice is one of a formal review queue, configurable flags, or lighter-touch supervision. After that, the last step in the skill's list is an offer to preview `/legal-clinic:ramp`, the skill that students run to onboard to the clinic.